Anthropic's guide "The Founder's Playbook: Building an AI-Native Startup" covers customer interview design in its chapter on the Idea stage, the phase in which a founder validates a problem before building. The chapter says that when a startup hypothesis involves more than one persona, Claude can design a different question set for each. Its example is a finance manager and a CFO, who have different relationships to the same problem. A single interview framework, the guide reasons, will flatten that distinction.